A sales-operations team has an agent that connects to an outside CRM service, and the developer needs somewhere to register, change and remove the login secrets for it. He looked for a top-level resource for them in the Python client and found none.

In Claude Managed Agents (beta), credentials are nested under vaults. A vault is made with `client.beta.vaults.create`, and credentials are handled at `client.beta.vaults.credentials`, which in Python and TypeScript offers `create`, `retrieve`, `update`, `list`, `delete`, `archive` and `mcp_oauth_validate`. The last method is the MCP OAuth validation call.

Go nests them the same way, under `client.Beta.Vaults.Credentials`, with `New`, `Get`, `Update`, `List`, `Delete`, `Archive` and `McpOauthValidate`. He can add the CRM secret with `client.beta.vaults.credentials.create`, change it with `update`, and retire it with either `delete` or `archive`.